# Design note: a single refresh coordinator per sign-in

**Context.** Our app uses signing in with Claude, a Beta Service, and several components want a current ID token. Sign-in has its own refresh rules. Those in OAuth endpoints and parameters and in Refresh the OAuth tokens apply to billing connections only.

**Decision.** All refreshes for a person go through one coordinator that holds the current `refresh_token` and sends one request at a time. Each response replaces the token, and the old one stops working with no grace period. Resending a replaced token might also end the newest tokens, so components never keep their own copies.

**Outcomes.**

| Result of the refresh | Coordinator's action |
| --- | --- |
| Success | Overwrite the stored `refresh_token` with the new one |
| 429 or 5xx | Wait at least as long as any `retry-after` header says, then retry with the same token |
| No response | Retry with the same token |
| `invalid_grant` on a retry | The earlier request completed, so sign the person in again |

**Scopes.** A caller may ask for a narrower `scope`, which the coordinator limits to scopes that the person approved. With no such request it leaves `scope` out, which returns every approved scope still on for the app. That also works after a narrower refresh. The response's `scope` field states what was granted.

**Signing algorithm.** Refreshes follow the app's setting, which is ES256 unless switched to RS256 in the Claude Console. The coordinator therefore doesn't record an algorithm per person: once a switch takes effect, people who signed in earlier also get ID tokens with the new one. The verifier accepts only the configured algorithm, and accepts both only during a switch.